A mobile team lead gets two questions at standup. One engineer asks why Claude Code is now able to react to events from the team's MCP servers, and another asks why she can no longer test in a phone simulator from the desktop app. Neither knows who changed anything.

Both behaviors depend on organization settings whose changes the Compliance API logs at `GET /v1/compliance/activities`. In a `ClaudeOrganizationSettingsUpdated` activity, the `updates` entry `claude_code_mcp_events_enabled` tracks whether members may have Claude Code watch MCP (Model Context Protocol) servers for events and act on them. The entry `claude_code_desktop_mobile_simulators_enabled` tracks whether members, and Claude acting for them, may use mobile simulators in Claude Code Desktop.

The lead asks an admin to pull both types and read `previous_value` against `current_value`. Each is an optional boolean and may be null.